**I run a website and I also use Claude. Is there any way to control or report what Claude shows people?**

Yes, and the route depends on which role you're in. As a site owner, you can control what shows up in Claude outputs that use web search. As a user, or simply a member of the public, you can report problematic content in two situations: when another user has shared it publicly, and when you received it yourself in a Claude output. Anthropic has separate instructions for each kind of concern, so start by deciding whether the problem is your own site appearing in Claude's web search answers or content that needs to be reported.